**The `location` field in an Agent Skills catalog**

`location` holds the path to a skill's `SKILL.md` file in the catalog, the list of available Agent Skills that an agent shows its model. It has two jobs. First, it enables file-read activation, where the model loads the skill by reading that path with its file-read tool. Second, it supplies a base path for resolving relative references in the skill body, such as `scripts/evaluate.py`. The field can be left out when a dedicated activation tool returns the skill directory path in its result. In every other case it should be included.